**Must tools, system prompt and `effort` stay frozen for a whole Claude API conversation to keep the prompt cache?**

No. Leave the top-level request alone and put the change in a system message inside `messages[]`, after the cached prefix. The three forms are gated separately:

- Instructions: a `{"role": "system", "content": "..."}` message, with no beta header, on supported models.
- Tools: `tool_addition` / `tool_removal` blocks on supported models, behind `mid-conversation-tool-changes-2026-07-01` or `inline-tools-2026-09-15`.
- Effort: a `{"role": "system", "content": [], "output_config": {"effort": ...}}` message, behind `mid-conversation-output-config-2026-07-01`.

The effort form covers Claude Fable 5.2 and 5.1, Claude Mythos 5.2 and 5.1, Claude Opus 5.6, 5.5 and 5, Claude Sonnet 5.6 and 5.5, and Claude Haiku 5.5 (thinking on only). Check each form's availability for your model individually.